**I maintain an MCP SDK and want to help with a proposal someone else wrote. Is the author the only one allowed to write its conformance test?**

You can write it. The conformance scenario for a Model Context Protocol (MCP) Specification Enhancement Proposal (SEP) may come from anyone: the SEP author, an SDK maintainer or any other contributor.

Checking the work is split between two parties. The SEP's sponsor, the Maintainer or Core Maintainer who acts on the sponsoring group's behalf, confirms that the scenario exists and that the traceability file `sep-NNNN.yaml` covers every normative statement. The maintainers of the conformance repository (github.com/modelcontextprotocol/conformance) review the scenario's pull request for technical correctness.